Migration from standalone Claude Design (claude.ai/design) brings design systems built there into Claude, where design systems are in beta on Pro, Max, Ultra, Team and Enterprise plans. A design system is a company's colors, type and components, written down once for reuse. The migration starts from the Artifacts page and covers the entire organization in one run. One person does it on behalf of everyone, and that person does not have to be an owner. The originals in standalone Claude Design are left unchanged, but the standalone version itself is closing.